# Code review: a `PreToolUse` guard in the Claude Agent SDK for TypeScript

The submitted fragment registers a hook callback, `checkCall`, for the `PreToolUse` event. The app targets SDK version 0.3.327 and passes no `canUseTool` permission callback.

```typescript
PreToolUse: { hooks: new Set([checkCall]) }
```

**Blocking: both containers have the wrong type.** A breaking change in 0.3.327 required arrays for a hook event's value and for a matcher's `hooks`. Here the event's value is a plain object and `hooks` is a Set, and both are refused, as are generators, `true` and numbers. The corrected form is:

```typescript
PreToolUse: [{ hooks: [checkCall] }]
```

**The guard can fail without refusing anything.** Version 0.3.325 added a `system/informational` warning tagged `hook_no_verdict`. It is sent when a `PreToolUse` hook can't run, can't answer or times out without refusing its tool call. Please log it, because it marks calls on which `checkCall` gave no decision.

**An allow from the hook is not always final.** Version 0.3.323 changed the case where a tool's permission check fails with an error after the hook allowed the call. The call goes to `canUseTool`, and it is refused when there is no callback. This app has none, so those calls will be refused. Add the callback if they should get a decision.

**Slow checks appear in the progress stream.** The same 0.3.323 release added a periodic `tool_progress` heartbeat while a turn waits on long-running hooks. Its `tool_name` holds the hook event, its `tool_use_id` begins with `hook-`, and its `parent_tool_use_id` may name no tool call. Progress handling must not assume that the parent lookup succeeds.